At `tool.list`, the event that sets the session's tool pool, Claude Code's sec-default mod drops a tool added by a `user`-tier hook (one from a plugin a person installed) wherever its `tool.register` rule would refuse that plugin a tool. Two conditions trigger this: managed settings hold `allowedMcpServers`, or the tool's whole name, compared fold to fold (lowercased, with separators collapsed), reads as a tool of a server or plugin the organization delivers. A plugin the organization vouches for by its `enabledPlugins` id gets no exception at this event, because the answer does not say which hook added an entry.